Claude Desktop v18.19841.1, released on 2026-12-01, changed how the app's versions are numbered: the first number moved to 18. It bundled Claude Code 2.1.334. The release notes for it also covered 18.19841.0, a build that some computers got first and that came with Claude Code 2.1.332. Anyone who updated from 6.28899.6 or earlier also received the changes from 7.37095.0, so the notes for 7.37095.0 applied to them too.